Kenji builds an essay-feedback tool for a tutoring company. He wants made-up student essays to test his prompt, and he wants some thought put into what a typical essay looks like before any is written. The Claude Cookbook notebook "Generate synthetic test data for your prompt template", written in Python for the Claude API, builds that step into its meta-prompt, the instruction that asks Claude for a test case. Before the test case, Claude is told to plan inside `<planning>` tags in two steps. First it summarizes the prompt template and states the goal of the user who created it. Second, it takes each variable, meaning each double-bracketed placeholder such as `{{ESSAY}}`, and considers what a paradigmatic, realistic value would look like. The values come only after that plan. Both versions of the meta-prompt, with and without user examples, include these two steps.